"Query workforce data in natural language, build compliance dashboards, plan reorgs, audit contracts, and automate HR workflows." That sentence is how one Claude marketplace listing states the jobs its connector supports. The listing belongs to Remote, which says it operates global employment, and the connector meant for those five jobs is Remote MCP, which gives an AI tool a connection to Remote's infrastructure.